**When Claude answers by asking to call my function instead of writing text, do I still get told how many tokens that turn used?**

Yes. A Claude API response to a tool use prompt reports its input and output token counts in the `usage` metrics, the same way every other response does. That holds when the reply stops with `stop_reason: "tool_use"` and carries a `tool_use` block, which is the structured call that your application runs. The second request of the round trip, where you send the outcome back in a `tool_result` block, is another API request and reports its own counts in `usage`. Read `usage` on both responses to see the input and output tokens of the whole exchange.